Anthropic's directory accepts submissions of Claude plugins that you build. Once a submitted plugin is published there, people on Free, Pro, Max, Ultra, Team, and Enterprise plans can find it and add it. Anthropic checks a plugin before it's listed, and every version of a plugin listed in the directory gets automated validation and a security scan.